**Q: Same token volume as last month, but our Claude Priority Tier capacity runs out sooner. The one change was switching requests to `inference_geo: "us"`. Related?**

Yes. The 1.1x multiplier for US-only inference affects capacity accounting as well as price. Under a Priority Tier commitment, each token consumed with `inference_geo: "us"` draws down 1.1 tokens from your committed TPM (tokens per minute). A minute with 20,000 US-only tokens counts as 22,000 before any other multipliers are considered.

This is consistent with how other pricing multipliers, such as prompt caching, affect the burndown rate, meaning the rate at which usage depletes the commitment. The `inference_geo` parameter is supported on Claude 4.6 and later models.